Setting something up before a meeting and then using it once the meeting starts involves two copies of a Zoom App. One instance runs in the main client, another runs in the meeting, and both can be active at the same time. To keep them in sync, the `zoom-apps-sdk` skill of the Zoom plugin for Claude says to use the Zoom Apps SDK pair `connect()` plus `postMessage()`. Multi-instance behavior is described in its `concepts/running-contexts.md` document.